**Q: I've done B2B sales for years, and I assume the lead-finder skill in Anthropic's Small Business plugin counts customer fit more heavily than anything else. Is that right?**

No. The lead-finder scoring guide gives fit and signal the same weight, 40% each, with reachability taking the remaining 20%. Fit means how well a company matches the customer profile, and signal means evidence that something is happening at that company right now, such as an expansion or a relevant hire.

The equal weighting is deliberate. In the guide's words, "a good-fit company with nothing happening is a cold call, and cold calls are what the owner was already doing badly." A strong profile match therefore counts for no more than a strong current trigger.